**Q: Hi! I'm a grad student and I'd love to get ChEMBL data in my Claude chats. How do I hook it up for myself?**

For an individual Claude user it takes three steps:

1. Navigate to Settings > Connectors.
2. Find "ChEMBL".
3. Click "Connect".

That sets up the ChEMBL connector, which gives Claude access to EMBL-EBI's ChEMBL database of bioactive molecules, their biological targets and activity measurements. You may see other instructions that mention Admin settings > Connectors and a button labeled "Add to your team". Those are for organization owners on Team and Enterprise plans who are adding ChEMBL for their team.